To spread load, a sports-statistics chatbot on Claude Models on Google Cloud (Google managed) rotates among several sets of credentials, picking one at random per call. Its retry after a refusal carries a token for cheaper billing, and the developer asks whether the rotation matters.

It does. The token comes from fallback credit, a beta Messages API feature that lowers the cost of retrying a refused request on another model. On Claude Models on Google Cloud (Google managed), Amazon Bedrock, and Amazon Bedrock (bedrock-runtime), there are no workspaces, so the token is bound to your caller identity.

The chatbot should record which identity made the refused call and use that identity for the retry. It sends `fallback_credit_token` from `stop_details` within 5 minutes, with the `fallback-credit-2026-07-01` beta on both requests. A token that fails returns a 400 error by default.